Four kinds of next step can come out of a product metrics review: an alert to set when a metric needs closer monitoring, an investment to make in something already working, an experiment to launch on a hypothesis for improving a metric, and an investigation to run into a worrying trend. The metrics-review skill, part of Anthropic's Product Management plugin, collects these under the heading Recommended Actions.